**Q: Who is responsible for pausing my own tool until a reviewer signs off, the platform or me? It's a custom tool that cancels subscriptions, running in Claude Managed Agents with async tools.**

**A:** You are. When a custom tool needs approval in a Managed Agents session with async tools (beta, header `managed-agents-2026-04-01`), hold the call in your own client until you allow it. Your client receives the cancellation request, keeps it pending, and carries it out only after the reviewer agrees. That hold covers the one call. The agent, which calls its tools from scripts, can continue along with its other scripts and the script's other calls. Record the approval from the reviewer, not from anything that the agent sends.